**Annotated script: a two-codebase fix request in Python with Claude Managed Agents**

The script below uses the Python SDK and the Managed Agents beta (`managed-agents-2026-04-01`). It assumes that `agent` already declares the GitHub MCP server and that `environment` exists.

```python
session = client.beta.sessions.create(
    agent=agent.id,
    environment_id=environment.id,
    resources=[
        {
            "type": "github_repository",
            "url": "https://github.com/org/frontend",
            "mount_path": "/workspace/frontend",
            "authorization_token": "ghp_your_github_token",
        },
        {
            "type": "github_repository",
            "url": "https://github.com/org/backend",
            "mount_path": "/workspace/backend",
            "authorization_token": "ghp_your_github_token",
        },
    ],
)

client.beta.sessions.events.send(
    session.id,
    events=[
        {
            "type": "user.message",
            "content": [
                {
                    "type": "text",
                    "text": "Fix the type error in /workspace/frontend/src/utils.ts, commit it to a new branch, and push it.",
                },
            ],
        },
    ],
)
```

**Note 1: the array.** A second codebase is a second dictionary in `resources`. Here each one states its URL, token and directory separately. C# and Go spell the array `Resources`.

**Note 2: the send call.** `events.send` takes the session ID first and a list named `events`. The instruction is an event whose `type` is `user.message`. Its `content` is a list of blocks, and the words sit in a block of type `text`.

**Note 3: the wording.** The request is plain English. The GitHub MCP server is what allows the agent to create the branch, commit the change and push it. This version names the mount directory because two repositories are present.

**Note 4: what follows.** Sending the message is not the developer's last point of contact. The session event stream delivers events as the work proceeds and lets the developer steer the agent while it opens the pull request.